A university lab wants to run a literature-review agent on its own cluster, with the agent loop and session history kept on lab hardware. A research engineer has been searching for the server software and can't work out how to obtain it.

The product she needs is self-hosted Claude Managed Agents, in which you host the service and the sandboxes in a cloud account or an on-premise data center. Access to the download is by request: contact your Anthropic account team.

The lab might already have access. Someone who belongs to a Claude Console organization with access signs in to the Claude Console at https://platform.claude.com, switches to that organization, and reloads the self-hosted Managed Agents documentation page. Once she has the software, the next steps are to start a server and run a first session.